A freelance plugin author wants her Claude Code plugin to say "ask the user" or "block this" just before auto mode consults its classifier. A client's organization runs the built-in `sec-default` mod, and she needs to know which of her answers will survive there.

The event is `tool.judge`. For a plugin that a person installs, `sec-default` applies these rules:

- The plugin's own deny stands.
- A deny holds over the plugin's ask.
- A built-in's or an organization's verdict holds over the plugin's rewording.
- Where the classifier gave no verdict, the plugin's ask stands, unless a host answers it or a ceiling (an organization's ask cap) caps the tool.

A held block goes on as the classifier's own. Whatever can follow a block with no plugin loaded can follow it here, and her plugin's ask is not kept for it.